Aisha is building the image for the machines that will run her team's Claude Code cloud tasks in-house. She is unsure whether she must supply a model endpoint and a model credential herself.

By default, both come from Anthropic. In a Claude Code self-hosted environment (public beta, Team and Enterprise plans, off by default), a runner program on her hosts starts each session, and model inference uses the Anthropic API. The Anthropic-hosted control plane, which queues and orchestrates sessions, delivers the API endpoint to each session. The session then authenticates with an OAuth token that Anthropic issues and that is scoped to that session.

This token differs from the environment secret, the shared credential that runners use to register with the environment. If Aisha wants model requests sent to her company's own cloud account instead, the runner supports Amazon Bedrock and Google Cloud's Agent Platform.